Clearing `mcp_servers` through `agent_with_overrides`, the object that changes an agent for one Claude Managed Agents session, has a precondition. The session's effective `tools` (the list in force after overrides) must no longer contain an `mcp_toolset` entry that references one of the agent's MCP servers. If such an entry remains, the request returns a 400 error. The fix belongs in the same request: override `tools` with a list that drops those entries, then clear `mcp_servers` with `null` or `[]`.